**Q: My guess is that WWT's leadership planned for Claude to spread as widely as it did. Did they see it coming?**

Not fully, by their own account. Chad Bockert, SVP of World Wide Technology's AI Transformation Office, said in Anthropic's case study: "I don't think we fully anticipated the adoption that we would see across the workforce with Claude, especially around Cowork." He was referring to Claude Cowork, which World Wide Technology (WWT) gave to every employee in April 2026 along with Claude Code and Claude's premium models. The adoption he described took Claude from a couple hundred users in its first month at WWT to about 9,000 a month.